The Claude Admin API methods left beta on September 30, 2026, becoming callable under `client.organization` in the SDKs and `ant organization` in the `ant` CLI. They covered organization info, members, invites, workspaces, API keys, rate limits, service accounts, workload identity federation, customer-managed encryption keys, and compliance settings. The releases were Python SDK 1.10.0, TypeScript SDK 0.130.0, C# SDK 12.52.0, Go SDK 1.77.0, Java SDK 2.67.0, PHP SDK 0.53.0, Ruby SDK 1.75.0, and `ant` CLI 1.37.0. Those versions also kept `client.beta.organization` and `ant beta:organization`.